**What do the screenshots and clicks actually land on?**

Mouse movement, keystrokes and screen captures requested through the Claude API's computer use tool (`computer_toolset_20260801`) all need a display, and you supply it. If a display is already available in your environment, connect to that one. Otherwise create a virtual one. The usual technology for the job is X Virtual Framebuffer, known as Xvfb, though something similar also works. The tool isn't currently available in Claude Managed Agents.